**Where `2026-10-21` goes in a Get RBAC Role request**

The value `2026-10-21` shows up in the example curl call that fetches an RBAC (role-based access control) Role from the Claude API. It travels as a request header:

```bash
curl https://api.anthropic.com/v1/organizations/rbac_roles/$RBAC_ROLE_ID \
    -H 'anthropic-version: 2026-10-21' \
    -H "Authorization: Bearer $ANTHROPIC_API_KEY"
```

For this beta endpoint, Get RBAC Role, which serves only Claude Enterprise organizations, the header takes a string and is optional. Its name is `anthropic-version`.